Halfway through the month, a translation agency's jobs stop running inside the localization tool that Tomás operates. The tool's log shows HTTP 402, and the agency wants to know whether it ran out of money or hit a cap.

Tomás sends these jobs to the Claude Messages API (`POST /v1/messages`) with the agency's user profile in the `anthropic-user-profile-id` header. The value of `error.details.error_code` in the response body is `linked_organization_spend_limit_reached`.

Two situations produce this code: the organization linked to the request's user profile has reached a spend limit that it set itself, or it lacks credit for the request. The response does not say which applies. Tomás therefore can't answer the agency's question from the error alone, and his message to them names both possibilities: their own spend limit and their credit.